**Q: Hi all! My support bot runs Claude Fable 5.1 at `low` effort with a retrieval tool, yet it often replies without looking anything up. What are my options?**

This is a known difference: at `low` effort, Claude Fable 5.1 is less likely than Claude Fable 5 to call a search or retrieval tool and more likely to answer from memory. You have two remedies.

The first is to change effort mid-conversation, raising it only for the turns that need a lookup rather than for the whole conversation. In some cases that is the simplest fix.

The second is a system prompt nudge toward verification. Tell the model that recognizing a name is not the same as knowing its current state, and that such names should be searched as the user wrote them.